An offer letter saved as a `.docx` file counts as finished work even when it never reaches DocuSign. That is the position taken by job-post-builder, a skill in Anthropic's Small Business plugin, for the case where both the DocuSign browser flow and the email fallback have failed. Claude's instructions at that point are brief: tell the user that routing did not take place, and give them the document.